**I was told we "should have" EFS. Where would it show up?**

*A manager says our organization was set up with Enterprise Frontier Safeguards, but nobody can point to proof. I don't want to create an S3 bucket for nothing.*

Open the Programs page of the Claude Console at https://platform.claude.com/settings/programs. An organization that has access to Enterprise Frontier Safeguards (EFS), which is in beta, sees it listed on that page with a **Configure** button.

Checking first is the right order. Access to EFS is one of the prerequisites for customer-owned storage, the feature that keeps a workspace's Sealed Safety Data in a bucket in your own cloud account.